A shopper who wants to gather items gradually while talking with Claude can assemble a cart as the conversation goes on, and can also track orders. A Supraise account is required for each of these. The two abilities, building a cart across a chat and following orders, belong to the Shopping by Supraise plugin in the Claude marketplace.